Design-space-explore, a skill in Anthropic's Claude for Manufacturing plugin, lists a failure mode in which its Autodesk Fusion connector replays an earlier script. There are two signs of it: geometry nobody asked for appears in the model, or read-only calls fail with "cannot modify." The skill's instruction to Claude is to stop and ask the user to restart Fusion, and it points to `reference/cad-adapter.md` for more.